**Which part of the policy JSON do I edit?**

*Looking at our AWS KMS key policy for Claude, and I'm unsure where the workspace restriction belongs. Also, the key's been in service for a while, if that matters.*

Find the statement with `"Sid": "AllowAnthropicCMEKCrypto"`. To limit an Anthropic CMEK (customer-managed encryption key) key to specific workspaces, you replace that statement with the conditioned version, which keeps the same `Sid` and carries conditions on your Anthropic organization ID and on the compartment ID of every workspace that uses the key.

The key's history does matter. For a key that already protects data, this replacement alone isn't enough, and the policy needs one more statement. Don't treat the swap as the complete change on such a key.